Region and workspace ID can reach a PHP or Ruby client for Claude Platform on AWS by two routes. With `AWS_REGION` and `ANTHROPIC_AWS_WORKSPACE_ID` in the environment, an argument-free `new Anthropic\Aws\Client()` (PHP) or `Anthropic::AWSClient.new` (Ruby) is enough. Otherwise the values go into the constructor, where PHP calls them `awsRegion` and `workspaceId` and Ruby calls them `aws_region` and `workspace_id`.